Authentication for Claude Managed Agents (beta) on the Claude API can take several forms, matched to where code executes:

- Local development: signing in with Anthropic's `ant` CLI is recommended.
- CI, or a server that has an identity provider: set up Workload Identity Federation instead.
- A further option: create a Claude API key and place it in the `ANTHROPIC_API_KEY` environment variable.